**Briefing: Rakuten's Code with Claude session on "AI-nization"**

Rakuten has a session at Code with Claude, listed on claude.com, about what it calls "AI-nization," an effort it describes as being driven across the company. The session description is written in Rakuten's own voice, so the positions below are Rakuten's claims.

*How Rakuten judges an agent.* The company says it evaluates the value of an AI agent along two dimensions. The first is autonomy, meaning how autonomously the agent can run. The second is breadth, meaning how broadly the agent can empower people across Rakuten's business.

*What the session covers.* According to the description, the session shares both the wins and the challenges that Rakuten has encountered while driving AI-nization, and it does so with real examples from production. Three topics are listed:

1. How Rakuten evaluates models to maximize business value.
2. Why the ceiling is set by how work is structured rather than by model intelligence.
3. How Rakuten turns AI memory into a corporate asset.

*The position to note.* Two of these topics are framed as "how" questions about Rakuten's practice, covering model evaluation and AI memory. The middle topic is framed as a "why," and it carries an argument. In Rakuten's view, the limiting factor is the way work is structured, and model intelligence is not what sets the limit. The exact wording is that "the ceiling is set by how work is structured rather than by model intelligence."